**Worked example: choosing components for a risk assessment agent**

Suppose a team at a financial institution plans an agent for risk assessment and follows Anthropic's financial services guide to building autonomous AI agents. Four choices come up.

**The model.** Risk assessment is one of two complex tasks, with financial analysis, that the guide names for Claude Sonnet models. It positions the Sonnet line as balancing strong performance with efficiency, so the team begins there.

**The foundation.** The team could start from Anthropic's Financial Analysis Solution (FAS), described as a production-ready foundation for agents aimed at financial services use cases. FAS is available in addition to Claude in Amazon Bedrock, and its pre-built integrations with over 10 financial data providers are what accelerate development.

**Data access and agent code.** For the data and tools the agent needs, the guide assigns the Model Context Protocol (MCP) the job of providing secure access. For writing the agent itself, it lists the Strands Agents SDK, whose purpose is to build and run agents with minimal code.

**The link to internal systems.** If the agent draws on the institution's own systems, Amazon Bedrock offers private endpoints in the customer's VPC, or virtual private cloud. The guide says these let an institution connect Claude to internal systems and keep complete isolation, a property it regards as critical for sensitive work such as anti-money laundering analysis.

The resulting plan pairs a Sonnet model in Bedrock with FAS integrations, MCP access, Strands for agent code and private endpoints for internal connections.